**Scenario: a second repository needs Claude API access, and the team wants to script it**

An engineer at `your-org` connected the team's first repository by hand. In the Claude Console she opened Workload identity (`platform.claude.com/keys/workload-identity`), clicked **Connect workload**, and chose the **GitHub Actions** tile. The wizard produced everything that Workload Identity Federation (WIF) needs for exchanging GitHub tokens for short-lived Anthropic access tokens: a federation issuer, a service account and a federation rule. She had permission to create all three in the Anthropic organization, which the setup requires.

For the next repository, `your-org/docs-bot`, she prefers the Admin API. No new format is involved, because the issuer and rule values do not change between the wizard and the Admin API. Her rule for pushes to `main`:

```json
{
  "name": "gha-docs-bot-main",
  "issuer_id": "fdis_...",
  "match": {
    "subject_prefix": "repo:your-org/docs-bot:ref:refs/heads/main",
    "audience": "https://api.anthropic.com",
    "claims": { "repository_owner": "your-org" }
  },
  "target": {
    "type": "service_account",
    "service_account_id": "svac_..."
  },
  "workspace_id": "wrkspc_...",
  "oauth_scope": "workspace:developer",
  "token_lifetime_seconds": 600
}
```

The `match` object brings together three things: `subject_prefix` for the token's `sub` claim, `audience` for its `aud` claim, and `claims` for additional fields such as `repository_owner`. She keeps it to the runs she intends to trust.

The other fields sit outside `match`. `issuer_id` points to the federation issuer by its `fdis_` ID. `target` has the type `service_account` and carries a `svac_` ID. `workspace_id` takes a `wrkspc_` ID, `oauth_scope` is `workspace:developer`, and `token_lifetime_seconds` is 600, or ten minutes.